**`pkill: refusing to run`**

This message means Claude Code, on Linux, declined a `pkill` or `pkill -f` command because the pattern matches its own process. It is returned in the Bash tool result and isn't printed as a banner in your terminal. Claude usually reads it and adjusts the command without help. The full text looks like this:

```text
pkill: refusing to run — this pattern matches the Claude CLI process (PID 12345). Narrow the pattern, or target your own children with `pkill -P $$ ...`.
```